**Support mailbag: three log lines from self-hosted workers**

Each question concerns memory stores on self-hosted workers for Claude Managed Agents (beta).

*"Our new Linux host runs the worker as an unprivileged account, and the log says `cannot create the memory store's folder`."*

Look for the companion text `the worker host must make this mount path writable`. The account that the worker runs as lacks permission to create directories under `/mnt/memory`. Create that directory and `chown` it to the account. This fix is not for macOS, which has its own host preparation.

*"Can our cleanup script delete the directory whenever it sees `something already exists at the memory store's path`?"*

Not unconditionally. The directory may belong to a live session on the same filesystem, or it may be a remnant from a killed worker. Have the script check whether any worker is still running a session on that path. When one is, do nothing, since that worker removes the directory after finishing with the session. When none is, delete the directory named in the log. Edits inside it that never synced are lost.

*"Work items fail with `the work item carried no sessions token`."*

The item's per-session `secret` (`Secret` in C# and Go) never arrived at the worker; Go surfaces this as `ErrSessionMemoryNoToken`. Check whether your code forwards the secret, and add that step if it does not. The remaining explanation is that your organization does not have memory stores enabled on self-hosted sandboxes. Contact support if your worker polls and runs sessions in one process and the message persists.